**Worked example: a study session with Claude's in-line visuals**

Consider a student using Claude's chat after March 12, 2026, when Anthropic introduced, in beta, interactive charts, diagrams and visualizations that Claude builds inside its responses.

The student opens by asking how compound interest works. No request for a chart is needed, because Anthropic said the feature would be on by default and that Claude decides when to build a visual. For this question, Anthropic's own example has Claude supplying a curve that the student can play around with. Had the student wanted to prompt a visual explicitly, a query like "visualize how this might change over time" or "draw this as a diagram" would be the way to ask.

Next the student turns to chemistry and asks about the periodic table. In Anthropic's example, Claude builds an interactive visualization where clicking around reveals more details. Like the curve, it sits in-line in the conversation, not in a side panel. Both visuals are temporary, so either one may change or disappear as the session moves on.

Before finishing, the student asks for a recipe and for the weather. These requests draw on purpose-designed formats that Claude began using earlier in 2026: the recipe arrives with ingredients and steps, and the weather comes with a visual. Anthropic groups those formats with the in-line visuals as a broader set of improvements to Claude's responses, and also points out that apps like Figma, Canva and Slack can be used directly within discussions.